Before approving a set of AI tools for her law firm's Microsoft 365 programs, an IT lead named Priya has to fill in a spreadsheet column headed "release status." She needs to know whether any of Anthropic's add-ins for the suite still carries a beta label.

None does. Anthropic offers four Claude add-ins for Microsoft 365, and according to its Claude changelog, the general availability of Claude for Outlook made all four of them generally available. Claude for Outlook, the add-in for the Outlook inbox and calendar, had been in public beta until that release, which also made it available on all paid plans. Priya can enter "generally available" in all four rows.